**Reviewing a plugin's MCP setup: questions and answers**

These questions follow the mcp-integration skill in the plugin-dev plugin (anthropics/claude-plugins-official), which covers Model Context Protocol (MCP) servers in Claude Code plugins.

**Is a plain `http://` URL acceptable?** No. The skill says to always use secure connections, so `https://mcp.example.com/sse` is correct and `http://mcp.example.com/sse` is not. WebSocket servers use WSS.

**How broad should `allowed-tools` be?** It should pre-allow only the tools that are needed, each by full name, and avoid a wildcard such as `mcp__plugin_api_server__*`:

```markdown
allowed-tools: [
  "mcp__plugin_api_server__read_data",
  "mcp__plugin_api_server__create_item"
]
```

**Where do tokens belong?** They belong in environment variables that the README documents, or the OAuth flow handles authentication. Tokens are never hardcoded in configuration, committed to git or shared in documentation.

**What does the validation checklist require?** It has seven items: valid JSON, a correct and accessible server URL, documented environment variables, tools visible in `/mcp` output, working OAuth or token authentication, successful tool calls from commands, and graceful handling of error cases.

**What if an item fails?** When the server does not connect, look at the URL, network connectivity, the authentication configuration and, for stdio, whether the server is running. When tools are absent, confirm the connection, match tool names exactly, run `/mcp`, and restart Claude Code after config changes. When authentication fails, clear cached auth tokens, re-authenticate, review token scopes and permissions, and confirm that the environment variables are set.